The RFdiffusion paper (Watson et al., Nature 2023, PMC10468394) defines in-silico success for a binder design with three conditions. Monomer pLDDT, a structure-prediction confidence score, must be above 80. Interaction pAE (predicted aligned error) must be below 10. The monomer's RMSD (root-mean-square deviation) to the design model must be under 1 Å. The thresholds reference of the binder-gauntlet skill in anthropics/life-sciences lists these values as conventions from the literature.